A backend developer has just moved to a new team. The repository is large, she has never seen it before, and she cannot tell which modules depend on which. She would like to start contributing right away instead of spending her first weeks tracing connections.

Qodo Aware is the Qodo product aimed at this problem. It uses Claude to help teams navigate unfamiliar codebases by explaining complex dependencies, and Anthropic's customer story on Qodo says this enables immediate contributions. Qodo Aware is one of four products through which Qodo deploys Claude across the development lifecycle. The others are Qodo Gen, an IDE extension that generates tests; Qodo Merge, which reviews pull requests; and Qodo Command, a CLI agent for complex bugs.